`outreach-sequence`, part of the Lusha plugin for Claude, drafts personalized B2B outreach for contacts the user already has. Its output is Email 1, optional Email 2 and 3, and LinkedIn copy. It works from two inputs: a positioning brief produced by the plugin's `outreach-research` component, which sets out what the user's company sells and to whom, and Lusha buying signals.